John Albert, an Anthropic business development rep, tells teams getting started with Claude to "Build the knowledge base before the workflows." By a knowledge base he means one external-facing document that gathers the questions a team answers repeatedly along with its best answers to them. His August 7, 2026 article adds that nobody has to write this document by hand. A team can point Claude at its relevant product docs and team channels and have Claude build the first version.